**When a mount failure calls for a new session (Bedrock Managed Agents, beta)**

A sandbox that stopped in the middle of a tool call, followed by a retry that fails as well, means the client should create a new Managed Agents session on Amazon Bedrock. The retry that comes first is a fresh message, sent after correcting any cause that exists; it prompts another attempt at the S3 mounts and copies. Previously accepted messages remain in the session and should not be repeated. These steps apply to `s3_mount_error`, which reports `exhausted` as its `retry_status` every time.